`voyage-multimodal-3.5` adds video to what Voyage AI by MongoDB can embed: it turns interleaved text, images, and videos into vectors. The generation before it, `voyage-multimodal-3`, works with interleaved text and content-rich images, including screenshots of PDFs, slides, tables, and figures. Both are called with `multimodal_embed()` instead of `embed()`. For video, the model to name is `voyage-multimodal-3.5`.